Finding no earlier quotes for a customer is not treated as evidence that the customer is new to the plant. What the absence establishes is that there is no precedent for this customer, and Claude is told to say exactly that instead of assuming a new relationship. The instruction is one of the fallbacks for missing inputs in the quote-build skill of Anthropic's Claude for Manufacturing plugin.